The Verification Portal lets a company accept the Platform Zero Data Retention terms a single time for its linked Claude organizations. The acceptance happens in an organization that's on the Claude API. Whoever accepts needs to be an admin of each linked organization, with three exemptions: organizations on Claude Platform on AWS, on Claude Models on Google Cloud (Anthropic managed), and on Microsoft Foundry. Coverage extends to linked organizations that are set to **Customer use** and aren't HIPAA-ready.